The product lead at a small tutoring startup wants lesson calls in the company's iPhone app to carry the brand's own look from day one, and her engineer is unsure whether to build that custom screen first. The iOS pointers page in the meeting-sdk skill of the partner-built Zoom plugin, found in Anthropic's knowledge-work-plugins repository, recommends a different order. For an iOS Zoom Meeting SDK integration, its practical guidance reads: "Start with default UI until basic join/start works." It also says to confirm the camera and microphone permission flows. Following it, the engineer keeps the SDK's default interface, gets joining and starting a meeting working, and checks that the app's camera and microphone permission flows behave as expected. The branded interface waits until basic join and start are working.